**The advisor in Claude Managed Agents**

Claude Managed Agents (beta) runs an agent inside a session, and a session can hold several threads, each a context-isolated event stream with its own history. The primary thread belongs to the agent the session was created for. An *advisor* is a second model that this primary thread can consult in the middle of a turn for strategic guidance. Typical moments are planning an approach, getting unstuck, and reviewing work before finishing.

Configuration lives in the agent's `multiagent` block, in a member named `advisor`:

```json
{"type": "enabled", "model": "<model id>"}
```

Those two fields, `type` and `model`, are the whole object.

An advisor is independent of the roster, the set of subagents that a coordinator agent delegates to. An agent with a full roster can have one, and so can an agent with no roster at all. Because it has its own member, the advisor never appears as an entry in `subagents.predefined_agents` or in `workflows.predefined_agents`.

Access is narrow. The primary thread is the only thread that consults the advisor. The coordinator's `list_agents` tool does not show it, `send_to_agent` cannot reach it, and roster agents have no way to ask it for advice.

Developers who know the Messages API may recognize the feature, since it exists there as the server tool `advisor_20260301`. The two surfaces differ in configuration and in delivery. The Managed Agents member takes no `max_uses`, `max_tokens`, or `caching` fields, and the advice travels through thread events instead of `advisor_tool_result` blocks.